**Q: I assumed plugin-dev was only about writing hooks for Claude Code. Is that all it does?**

No, hooks are just one of its subjects. The Plugin Developer Toolkit (`plugin-dev`), a toolkit for building Claude Code plugins, features 7 specialized skills. Between them, those skills cover:

- hook development
- MCP server integration
- plugin structure and settings
- slash command creation
- agent development
- skill authoring

Someone who wants to add a slash command to a plugin, build an agent, connect an MCP server, write a new skill or work out the plugin's layout and settings will find that topic among the 7 skills, alongside the material on hooks.